Before a pilot begins, a hospital integration engineer wants to know whether letting Claude connect to a records system means it could also change what is stored there.

In Anthropic's Claude for Healthcare plugin, the connection to an electronic health record (EHR) goes through the FHIR connector, and that connector ships read-only by default. Write tools do exist, but they require an explicit opt-in scope at login. If the engineer does not opt in to that scope when logging in, the connector stays read-only. The plugin's README attaches a direct warning to the write tools: "do not point them at a production EHR." The plugin as a whole is experimental and provided as-is for evaluation against test or sandbox systems, so a sandbox is where any trial of writing belongs.